**Q: I'm a chemist, and my impression is that Claude Science is strictly a biology tool. Am I right to skip it?**

That impression is mistaken, although it has a basis. Anthropic built Claude Science, its agentic research app, first for computational and dry-lab biologists, the researchers whose work is done on computers instead of at the bench. The starter catalog that comes with the app also skews to biology.

The core of the product is not limited to that field, however. Anthropic says it extends to chemistry, neuroscience, and ML (machine learning) research. So biology was the first audience and dominates the starter catalog, while chemistry is one of three other fields Anthropic names as within the core's reach.